MCP Resources are structured data or content that give a language model additional context. They come from a Model Context Protocol (MCP) server and form one of the three server primitives in specification version 2026-07-28, alongside Prompts and Tools. Where a Prompt is a template or instruction and a Tool is an executable function, a Resource is the data or content itself.